**How to follow the reading order of `morning-plant-pulse`**

`morning-plant-pulse` is Chain 3 of the Claude for Manufacturing plugin, an unmaintained reference implementation. It runs `data-consolidate`, follows with `daily-production-report`, and finishes with its own publish step. The skill tells Claude which reference file to load at which moment.

1. **Join the exports.** When the engine cannot run, load the `data-consolidate` skill file, which covers the join and the eight mismatch classes. Should a match depend on a normalization nobody has approved, read `shared/approval-gates.md`.
2. **Compute the report.** Load the `daily-production-report` skill file for OEE (overall equipment effectiveness), the rankings and the reschedule scope boundary.
3. **Prepare the page.** Ahead of building it, load `reference/compute-engine.md` to learn what `pulse_model.json` holds and how its parts are labelled.
4. **Publish.** The skill calls this step 3 and attaches these files to it: `shared/live-dashboard.md` (finding, creating and updating the dashboard, the tool calls, the fallback), `shared/contracts/pulse-day-record.md` (every field of the per-day record, and the gap rule), and `reference/operations-dashboard.md` (the Today and Trend panels).
5. **Check any statement about the trigger.** Read `shared/scheduling.md` before claiming anything about it.

The fallback applies when the `Artifact` or `ArtifactData` tools are not available, and an unattended run is no exception. Claude is then to put the page in the conversation, add its placement line, which tells the user to save it over yesterday's, and write "the dashboard was not updated." The day record stays in the structured output with a not stored mark. Three words are ruled out in that situation: "updated," "scheduled" and "shared."